**Q: My team is split: some on zsh, some on bash, one person on Windows. What goes in our onboarding notes so the Claude API key sticks around for the `ant` CLI?**

Each platform needs `ANTHROPIC_API_KEY` saved so that new terminals pick it up. With zsh or bash, append the export line to the shell's startup file and reload that file.

zsh:

```bash
echo 'export ANTHROPIC_API_KEY=sk-ant-api03-...' >> ~/.zshrc
source ~/.zshrc
```

bash:

```bash
echo 'export ANTHROPIC_API_KEY=sk-ant-api03-...' >> ~/.bashrc
source ~/.bashrc
```

Your Windows user runs `setx` in PowerShell:

```powershell
setx ANTHROPIC_API_KEY "sk-ant-api03-..."
```

Add a reminder for that person: the `setx` change takes effect in a new terminal, so they need to open one before running `ant`.